The NY Law Exam and the DC Mandatory Course do not count toward a candidate's Uniform Bar Exam (UBE) score. They are examples of the separate state law components that many UBE states require, which are either pass/fail or supplementary. A pure UBE jurisdiction, by contrast, gives only the MBE, MEE and MPT, applies a single set of rules, and tests nothing state-specific. That account of exam structure is the one given in `bar-prep-questions`, a Law Student plugin skill in Anthropic's claude-for-legal GitHub repository.